A self-taught programmer finishes his exercises, but his version behaves differently from the reference, and he wonders which of the many files he has to compare. For Deal Desk, the Claude Managed Agents workshop app in anthropics/cwc-workshops, the search is narrow. Between `starter/` and `solution/`, only the route handlers under `app/api` differ. The UI, the lib code and the config are identical in both.

From inside `solution/`, one command shows every difference:

```bash
diff -ru ../starter/app/api app/api
```

From the workshop's root folder, the equivalent is:

```bash
diff -ru starter/app/api solution/app/api
```

Since nothing outside `app/api` differs between the two apps as shipped, that output covers everything the exercises ask him to fill in.